**Model Armor: what is it meant to stop?**

Three kinds of threat: prompt injection, tool poisoning, and data leakage. The on-demand webinar "Claude on Google Cloud: Monitoring and Securing Agents at Scale," from Anthropic and Google Cloud, describes Model Armor as designed to detect and block all three at runtime, meaning while an agent is running. How Model Armor is designed to do this is one of the listed learning topics of the session, which addresses security and IT teams' questions about running Claude agents in production.